# Dividing a Reserve Review Among Claude Cowork, Claude for Excel and Claude for Word

Claude Academy's insurance reserve review example follows someone who must check a quarterly reserve workbook and then write the memo for a state filing. Three tools share the job, and they are used in a set order.

The review begins as a conversation with Claude in Claude Cowork. There Claude validates the workbook's formulas and compares the quarter with prior periods. The second stage, repairing the workbook, belongs to Claude for Excel and is done with the file open. The third, drafting the filing narrative, belongs to Claude for Word. Because the last two stages run inside Excel and Word, both the Claude for Excel add-in and the Claude for Word add-in must be installed.

Context passes from the second stage to the third. A Claude for Excel conversation carries into Claude for Word, so the assistant beside the filing memo already knows which formulas were corrected and which reserve movements need a written explanation. The user does not describe the reserve walk (the comparison of reserve figures with the prior quarter) a second time and can simply write:

```
draft the reserve adequacy section and the methodology disclosure
```

Responsibility is divided as well. Claude checks formulas and flags anomalies, while the person running the review signs off on the reserves. The example's opening prompt sets this up in its last line, "Show me the flags before I touch anything," which puts the user's reading of the flags ahead of any change to the workbook.